If an admin key pulls the same member-owned plugin archive three times through the Plugins API of a Claude Enterprise organization, each pull can add its own event to the Compliance API Activity Feed, although the feed may also record nothing. Such an event shows the key as `api_actor` and points to the owning member, the version, the plugin and the marketplace purely by ID, so no one is named in it. Its event name is `claude_plugin_archive_accessed`.